**Losing the cache during a long pause**

Prompt caching in the Claude API keeps a cache for a certain lifetime. An agent that pauses on a slow custom tool for longer than that lifetime no longer has the cache afterward. With async tools, available on models that support them, such a pause happens when Claude calls `wait` and your application delays its answer until a result, a user message or the time limit arrives. This delay is known as holding the wait call, and it costs the cache when it runs past the cache's lifetime.